**Minimum Claude Desktop version and OS for running an EDR sensor in Cowork?**

Version 4.4212.0 or later on both supported platforms. On macOS, the app requirement is Claude Desktop at that version. Windows has more conditions: you need the .msix build of Claude Desktop, 4.4212.0 or later, on Windows 10 or 11, with hardware virtualization and the Virtual Machine Platform feature both turned on.

Device management is also required on either platform. These requirements apply to running an endpoint detection and response (EDR) sensor in Claude Cowork's local virtual machine, a beta feature for Team and Enterprise plans.